**The Deploy section of `/deploy-checklist`**

In the template generated by `/deploy-checklist`, a skill from the Engineering plugin in Anthropic's knowledge-work-plugins repository, the section titled Deploy covers the rollout itself. It comes after Pre-Deploy and before Post-Deploy, and it lists five checkbox items that begin in staging and end with a check of key user flows:

```markdown
### Deploy
- [ ] Deploy to staging and verify
- [ ] Run smoke tests
- [ ] Deploy to production (canary if available)
- [ ] Monitor error rates and latency for 15 min
- [ ] Verify key user flows
```